To learn which model or agent harness suits its work, an engineering team can run agents on its own tasks, compare the candidates, and measure cost, quality and performance. A Claude Marketplace listing presents this capability under the heading "Benchmark and evaluate agents". The product that offers it is Warp, a platform for building and running cloud software factories.